**Narrowing the Claude model list on Microsoft Foundry by elimination**

Foundry hosts Claude either on Azure infrastructure or on Anthropic infrastructure, with Anthropic operating the service in both cases. Three filters, applied in order, shorten the candidate list.

**Filter 1: Must the deployment be hosted on Azure?** If so, these remain, and all of them are also offered hosted on Anthropic:

- Opus: `claude-opus-5-5`, `claude-opus-5`, `claude-opus-4-8`
- Sonnet: `claude-sonnet-5-6`, `claude-sonnet-5-5`, `claude-sonnet-5`
- Haiku: `claude-haiku-5-5`, `claude-haiku-4-5`

This filter removes `claude-opus-5-6`, `claude-opus-4-7`, `claude-opus-4-6`, the deprecated `claude-opus-4-5`, `claude-sonnet-4-6`, the three Fable models (`claude-fable-5-2`, `claude-fable-5-1`, `claude-fable-5`), and the limited-availability Mythos models. Recency is no guide here: Claude Sonnet 5.6 runs on Azure, while Claude Opus 5.6 does not.

**Filter 2: Can a request exceed 200k tokens of context?** If so, strike Claude Haiku 4.5 and Claude Opus 4.5. They are the two Foundry models limited to a 200k-token context window, and every other available model has 1M tokens.

**Filter 3: Is Claude Opus 5.6 still a candidate?** It belongs to the Covered Models, which require 30-day data retention unless the customer qualifies to use them with zero data retention. The account team answers whether an organization qualifies.

As an example, take a workload that needs Azure hosting and sends prompts of 400k tokens. The first filter leaves eight models and the second drops `claude-haiku-4-5`, so seven remain. If the team wants a Haiku model, the choice is `claude-haiku-5-5`.